**`compaction` block conditions for starting the next thread**

A `compaction` block can seed a new Claude Messages API message thread (beta) after you dropped `thread` because an async tool call was running at an earlier block. It must be a later block and meet two conditions: it has a summary, and no call is running at it. Until one qualifies, keep sending the conversation without `thread`. Once one does, start the thread from that block alone. This applies to conversations that send the `compact_20260112` edit.